How will the worker claim work, and where will each session run? Deploying self-hosted workers for Claude Managed Agents (beta) means answering both. One possible pair of answers is continuous polling, called always-on, together with running all sessions inside the worker's one process, called in process. A single `ant` CLI worker set up that way is what the self-hosted sandboxes quickstart runs.